**Review comment: opting in to cache diagnostics only after a miss (Python SDK)**

A pull request for a Claude Messages API chat loop tries to send `diagnostics` only when the last turn read nothing from the prompt cache:

```python
kwargs = {}
if last_cache_reads == 0 and prev_id:
    kwargs["diagnostics"] = {"previous_message_id": prev_id}

response = client.beta.messages.create(
    model="claude-opus-5-6",
    max_tokens=1024,
    cache_control={"type": "ephemeral"},
    system=SYSTEM,
    messages=messages,
    **kwargs,
)
```

**The comparison has nothing to look up.** The API stores a fingerprint only for requests that include the `diagnostics` object. When the earlier turn omitted it, `prev_id` points to no stored fingerprint and the result is `previous_message_not_found`. Opting in every turn stores no prompt text: a fingerprint holds only cryptographic hashes and token-count estimates, keyed by response `id` and scoped to your organization and workspace.

**The trigger misfires after turn one.** Zero reads are normal on the first turn, because the cache is being written. Sent with `previous_message_id: null`, that turn always returns `diagnostics` as `null` and needs no investigation.

**Old ids will not help.** Saving ids to compare against later fails too, since fingerprints expire after a short period. Compare closely spaced requests.

Suggested change, with `prev_id = None` before the loop:

```python
response = client.beta.messages.create(
    model="claude-opus-5-6",
    max_tokens=1024,
    cache_control={"type": "ephemeral"},
    system=SYSTEM,
    messages=messages,
    diagnostics={"previous_message_id": prev_id},
)
prev_id = response.id
```

With this in place, a later turn showing a `*_changed` type and low or zero `usage.cache_read_input_tokens` means the request changed, and `cache_miss_reason.type` names the cause to fix.